A weekend maintenance window is penciled in at a pet-adoption platform. The plan is to take the site's Claude-written animal profiles and its adopter chat offline, move both to Google Cloud at once, and hope Monday goes well.

No such window is required. When a company moves from an existing Anthropic organization to Claude Models on Google Cloud (Anthropic managed), it ends up with two independent organizations that can serve traffic in parallel. The profile writer can move this week and the chat next month. Meanwhile the existing organization keeps its current billing.

Two checks come before production traffic shifts. The team compares the features that its code uses with the feature support of the Anthropic managed offering. It also reviews the new organization's rate limits, shown on the **Rate limits** page in the Claude Console and readable from code with the Rate Limits API.